**Can existing JSON be pasted into an `ant` flag?**

Yes. When a Claude API request field is structured, such as an object, the `ant` CLI takes strict JSON as the flag's value. The same value can be typed with fewer quotes by leaving the keys bare, a form called relaxed-YAML syntax. Single values such as a name go straight after their own flag. These two commands set the same model on a beta Managed Agent:

```sh
ant beta:agents create --name "Notes Agent" --model '{"id": "claude-opus-5-6"}'
ant beta:agents create --name "Notes Agent" --model '{id: claude-opus-5-6}'
```